**No CRM connected. Will a Small Business plugin skill dig through Drive instead?**

No. In Anthropic's Small Business plugin, the third tenant-scope rule says that a missing data connector never falls back to a document store such as Google Drive, M365, Notion or Dropbox. When there is no opportunity feed, no CRM or no ledger, Claude is given three alternatives: web research where a public source exists, an upload, or a question to the owner. The rule states that a missing connector never means "look in Drive for something similar." That fallback is the one behind the failure the rules are meant to prevent, where `grant-rfp-writer` reads a Drive belonging to a different company.